**Q: My Claude Code mod needs to decide which hooks to register after fetching some data. Is it too late to call `on()` once `session.start` is running? And can the mod tell who pressed Stop?**

It isn't too late. Claude Code 2.1.335 (December 3, 2026) added support for mods calling `on()` inside their `session.start` hook. Hooks can therefore be registered based on the result of a fetch or an MCP (Model Context Protocol) call made in that hook.

For the Stop question, the same release added two fields to the `session.stop` mod event, `source` and `via`. They say who sent the Stop and how it arrived. Both additions date from 2.1.335, so check that anyone running your mod has that version or a later one.